Risk detection results in self-hosted Claude Managed Agents are laid out as rows, one for each combination of risk and agent, and high risk is listed first. They appear on the **Risk detection** page after a check of agent sessions has finished. To go deeper, select a risk and then a session. That view gives the finding, the evidence, and a recommended fix.